**Two quick ones for Claude Desktop on 3P: can I cap effort per model, and can I give a model a friendlier picker name?**

Both are attributes of an entry in `inferenceModels`, the model list for the picker. `maxEffort` sets the highest effort level offered for the model and accepts `low`, `medium`, `high`, `xhigh` or `max`. Claude Desktop hides the levels above it and never requests them. Spell it carefully, since an unrecognized value is treated as low. `labelOverride` is the text shown in the model picker; left blank, the label is auto-formatted from the ID.

```json
[{"name": "claude-sonnet-5", "maxEffort": "high", "labelOverride": "Team Sonnet"}]
```

This entry appears as "Team Sonnet" and never offers `xhigh` or `max`.